Claude Opus 5.6 and Claude Sonnet 5.6 both read `thinking` blocks from Claude Opus 5.5, Claude Sonnet 5.5, Claude Haiku 5.5, Claude Opus 5 and earlier Opus, Sonnet and Haiku models. Claude Opus 5.6 also reads blocks from Claude Sonnet 5.6, Claude Fable 5.2 and Claude Mythos 5.2. No other model reads theirs, so a move away from either loses the reasoning for that request, except Claude Sonnet 5.6 to Claude Opus 5.6. These Claude API rules have not yet been observed directly.